QuickBooks year-end mode in the tax-season-organizer skill, part of Anthropic's small-business plugin, pulls all bill payments and checks to vendors for the full tax year, January 1 to December 31. It keeps vendors typed "1099 eligible" or categorized as consulting, contract labor, subcontractor, freelance, design, legal, accounting, marketing or staffing. For each vendor it captures the name (legal name if available), EIN or SSN, total payments for the year, payment dates and amounts, and the vendor type or 1099 eligibility flag. An EIN or SSN in the profile indicates a W-9 on file.